Both features read `active`, a few minutes have gone by, and requests are still refused with a 400 error: at that point a platform offering Enterprise Frontier Safeguards (EFS) on Claude Platform goes to its account team. The features in question are `storage` and `human_review_exemption`, and either one lingering at `inactive` after a few minutes is itself a cause. Two other causes lie in the request: it carries no approved user profile ID, or the platform sent its own traffic through the EFS workspace, which it shouldn't do. These are the causes behind approval errors such as `storage_not_approved`.